USD 600, the contractor payment threshold for 1099-NEC prep, comes from US law, and Claude is instructed to identify it that way in tax-season materials prepared through Anthropic's Small Business plugin. The amounts in those materials are to carry the currency code of the business. Both instructions appear in the country check at the start of the plugin's tax-season-organizer skill.